**Q: Our initiation reports tend to run long and look text-heavy. Does Anthropic's initiating-coverage skill let Claude go past 25 charts, and is there some ratio it aims for?**

It does allow more. Step 4B of Task 4 (Chart Generation) in the initiating-coverage skill, from Anthropic's financial-services repository, is an optional step that adds 1-10 charts to the 25 required ones, bringing the total to 26-35. The extra charts are drawn from a list of ten that the skill supplies, such as Unit Economics Evolution and Debt Maturity Schedule.

According to the skill, these optional charts provide additional visual storytelling and help achieve the density target in Task 5, which is "1 chart per 200-300 words".